An app developer has built an iPhone shortcut that sends bug reports to Claude, and he also asks Claude questions through Siri. Before sharing the idea with his team, he wants to know which model answers those requests.

Both routes use the "Ask Claude" intent in Claude for iOS, the feature that sends questions or tasks to Claude without opening the app. Whether the intent is used on its own (from Spotlight search, Siri, the Share menu, or an app that supports iOS intents) or as an action inside the Shortcuts app, it uses the default model the user sees when opening the Claude app. To find out which model handles his bug reports, the developer opens the Claude app on that iPhone and looks at the default model shown there.

The intent and its use in Shortcuts are available on iOS 18 and above.